`error=server_error` reports a persistent sign-in failure to Claude in connector sign-up with Claude, which is in beta on Claude Platform. It applies when your sign-in request to `auth.claude.com` fails for some reason other than `access_denied`. Don't send it at the first failure: keep Claude's saved authorization request and offer the person another try. If the retry fails too, redirect to the `redirect_uri` from Claude's request with this error and Claude's `state`.